**I'm hand-writing my first registry policy for Claude Desktop on third-party (3P). How should simple values such as on/off switches, numbers and provider names look?**

In a macOS profile or Windows registry policy, write each simple value as a string, following the type that the configuration reference gives for the key:

- **string**: plain text, such as `vertex`.
- **enum** (a fixed set of choices): one of the values the key's entry lists, as plain text, such as `gateway`.
- **boolean**: `"true"` or `"false"`. `1` and `0` work too.
- **integer**: a decimal string, such as `"3600"`.
- **number**: a decimal string, such as `"0.85"`.

For an enum key, check the key's entry first, because you are limited to the values listed there.